**Too many candidates for the screening run**

When a Claude API latency experiment has more model, effort and thinking combinations than its screening run can fit, rank them by what they were measured to cost and how long they took per task, and postpone the highest. A model's list price does not decide it. Every model retains one entry, its defaults, which prevents any from vanishing entirely. This trimming rule governs the quick first pass, run on an eval subset, in a measured latency search.